**Azure login for Claude Code Action on Microsoft Foundry: which action, which inputs?**

Use `azure/login@v2`, as the Claude Code Action example workflow for Microsoft Foundry with OIDC (OpenID Connect) does. It passes three inputs, each from its own secret: `client-id` from `AZURE_CLIENT_ID`, `tenant-id` from `AZURE_TENANT_ID`, and `subscription-id` from `AZURE_SUBSCRIPTION_ID`.

```yaml
- name: Authenticate to Azure
  uses: azure/login@v2
  with:
    client-id: ${{ secrets.AZURE_CLIENT_ID }}
    tenant-id: ${{ secrets.AZURE_TENANT_ID }}
    subscription-id: ${{ secrets.AZURE_SUBSCRIPTION_ID }}
```

This Azure step opens the example, ahead of the step that runs `anthropics/claude-code-action@v1` with `use_foundry: "true"` to select Microsoft Foundry as the provider.